**Am I right that a line only has to meet one test, not both, to get commentary from the variance-commentary skill in anthropics/financial-services?**

Yes. The variance-commentary skill, part of the month-end-closer plugin, tells Claude to flag a line for commentary if either of two conditions is true. The first is that the line's absolute variance is at or above the firm's materiality threshold. The comparison is "≥", so a variance exactly equal to the threshold qualifies, and because the variance is absolute, a decrease counts as well as an increase. The second is that the line is on the "always comment" list, which holds revenue, headcount cost and cash. One condition is enough: a line outside the list is flagged on variance, and a listed line is flagged whatever its variance.